**Knowing when the compliance activity feed is exhausted**

A short page doesn't mean the end of the feed in Anthropic's Compliance API: fewer than `limit` activities may arrive while more remain. The signal to watch is the boolean `has_more`, whose default is `false`, and paging should continue until it is `false`. It sits at the top level beside the `data` array of activities and the string-or-null fields `first_id` and `last_id`. All four are optional parts of the `GET /v1/compliance/activities` response.